Looking through usage, Kenji notices that members of his consulting firm turn Claude up to its most intensive setting even for two-line emails. He is an Owner on Claude Enterprise with usage-based billing, and he'd like a more modest starting point and an upper bound, without taking the choice away completely.

The Effort level control covers both. Higher effort uses more tokens than lower effort, so the level that members run at affects spend. Claude Enterprise lets an admin do two separate things with it: choose the effort level that new conversations start at, and cap the highest level that members are able to select.

Kenji can lower the starting level so routine requests begin cheaper in tokens, then set a ceiling so nobody selects above it. As a model setting, effort can also be set by custom role.